Marisol maintains a small inventory app. On Monday she sat beside Claude Code for a short session and watched the messages scroll by while it renamed a function. That night a job fired in continuous integration and had Claude Code rework the reporting module with nobody in the loop. She wonders whether both changes deserve the same review.

They don't. Work from a Claude Code run should be verified in proportion to how little it was watched. For the short session she followed, a quick glance is enough. The overnight job needs a real check, because no one saw what happened and she has to reconstruct it after the fact. The same applies to any unattended run: the less she watched, the more she verifies before shipping.